**Q: How do I rename a Claude telemetry destination so people can tell our collectors apart? And can I remove the name later?**

Use `display_name` in the Claude API's beta Update a Telemetry Destination request, `POST /v1/organizations/telemetry_destinations/{destination_id}`. It sets a new human-readable name for the destination, which is your organization's OpenTelemetry export target. The name must be 1 to 255 characters long.

```json
{"display_name": "Production collector"}
```

To remove the name, send `null`, which clears it:

```json
{"display_name": null}
```

An empty string isn't the way to clear it, because the minimum length is one character. If you leave `display_name` out of an update, the stored name stays as it is.